The head of legal operations at a mid-sized company is curious how regulators are approaching the AI tools that lawyers use, and wants that news arriving alongside his other regulatory reading. Anthropic's claude-for-legal repository has a Regulatory Source Catalog for the reg-feed-watcher skill in its regulatory-legal plugin, and it lists two legal tech RSS feeds that need no authentication. Artificial Lawyer, at `https://www.artificiallawyer.com/feed/`, covers legal tech and AI regulation news. LawSites, written by Bob Ambrogi and found at `https://www.lawsitesblog.com/feed`, covers legal tech and also the regulation of legal AI. Both sit among the catalog's secondary sources, meaning commentators rather than regulators, so their items are tagged `[secondary source]` in the digest and treated as leads, not authority. The catalog verified these URLs as of May 2026 and warns that feed URLs change.